**Q: One Claude Tag Slack channel only, via Terraform. How?**

Add the optional `slack_channel_id` argument (String) to the `anthropic_beta_claude_tag_slack_channels` data source in the Anthropic Terraform provider:

```hcl
data "anthropic_beta_claude_tag_slack_channels" "one" {
  slack_workspace_id = "T0123ABCD"
  slack_channel_id   = "C0456EFGH"
}
```

The value is Slack's identifier for one channel of that workspace, the same one a channel object shows as `slack.channel_id`, starting with `C` or `G`. Do not pass the channel object's `id`, which is the identifier starting with `slch_`. With `slack_channel_id` set, the result holds that channel alone. If the channel is not set up, the result holds nothing, so a configuration that reads it should be ready for an empty result.